**Q: Am I right that Spotify's Claude agent takes on real migrations, such as framework upgrades that break things, and isn't limited to simple find-and-replace edits?**

That's correct. Anthropic's case study says that Spotify's background coding agent, built on the Claude Agent SDK, handles complex migrations that were previously challenging to automate. It gives three examples: converting Java AutoValue classes to Records, managing framework upgrades with breaking changes, and making configuration updates that require codebase awareness. Before the agent, Spotify's automated changes relied on deterministic scripts written with abstract syntax tree (AST) manipulation or regex patterns, which limited most of them to simple modifications and left migrations that need context and judgment as manual work.